**Zoom Virtual Agent Report scopes**

The Report group of Zoom Virtual Agent (ZVA) contains five endpoints, and all of them are listed with read scopes in admin form only. The mapping below comes from the granular OAuth scopes reference in the oauth skill of the partner-built Zoom plugin, which is kept in the anthropics/knowledge-work-plugins repository.

```
Get ZVA engagements        zva:read:list_engagements:admin
Get ZVA query details      zva:read:list_queries:admin
Get ZVA Surveys            zva:read:list_surveys:admin
Get ZVA variable details   zva:read:list_variables:admin
Get ZVA transcripts        zva:read:list_transcripts:admin
```